**OAuth scope of a Google Cloud identity in Claude Tag**

The OAuth scope for a Google Cloud identity in Claude Tag's federated agent access is always this value, and no setting changes it:

```
https://www.googleapis.com/auth/cloud-platform
```

On Google Cloud APIs, IAM decides what the credential can do. An API that requires an OAuth scope of its own answers 403, whatever IAM allows.